Does the client send its secret verbatim in an outbound request? That question comes first when an agent in Claude Managed Agents (beta) runs a CLI, SDK or direct API call that reads a key from its environment. For eligible clients, the sandbox holds only an opaque placeholder, the real value is substituted as the request leaves (at egress), and the agent never sees it. The vault credential type doing this is `environment_variable`, keyed by the variable name in `secret_name`. It is not yet available with self-hosted sandboxes.